The Claude Tag Gong connector works by calling Gong's HTTP API. Two similar-sounding things should not be confused with it. It is not an MCP (Model Context Protocol) server, and it is not the personal claude.ai connector of a member. An admin adds it under Organization settings > Claude Tag > Claude's connectors, and Claude uses it in channels where it is on.